How many plugin versions really failed their security check? A craft brewery group's developer counts only `fail` results for a monthly report and files the rest as passes or soft warnings.

The count can come out low. With content scanning on, the Plugins API for Claude Enterprise reports results in each version's `content_scan`, and `completed` with `warn` has two possible meanings. It can be a true warning. It can also be a failed scan that someone allowed in claude.ai, either an organization owner or a member whose custom role can manage **Libraries**. The API can report such an allowed failure as `completed` with `warn`, along with the failed scan's `reason`.

Nothing in the response shows that a version was allowed, so no field separates the two cases. The report should label the `warn` group "warning or allowed failure" and print each `reason` next to it.